**Questions and answers: plugins and network access in Claude Code cloud and web sessions**

*What does `@synced` after a plugin name mean?*
In Claude Code cloud sessions from version 2.1.239, plugins synced from claude.ai are labeled `name@synced`. They can be switched on or off with:

```
claude plugin enable <name>@synced
claude plugin disable <name>@synced
```

*Can a synced plugin replace one I installed myself?*
No. If the names match, the synced plugin never overrides the installed one.

*How can a plugin marketplace authenticate its downloads with a short-lived token?*
Version 2.1.238 added `headersHelper`, which can be placed on a url marketplace or on a catalog entry. It runs a command that produces HTTP headers, and those headers are used for catalog fetches and for archive fetches from the same origin.

*When does a catalog entry's helper command execute?*
Only during an install or update of that particular plugin, and only after Claude Code has displayed the command. `claude plugin install` and `claude plugin update` prompt with `[y/N]`; passing `-y` skips the prompt.

*Do Bash requests to Anthropic's website follow my web environment's domain list?*
Yes, as of 2.1.239. In Claude Code on the web, traffic from Bash and other tools to anthropic.com hosts that are not the API, for example www and docs, passes through the session's network proxy, which means the environment's allowed domains govern it.